**We're thinking about building our own review or triage bot. Have any startups actually done that, and what do theirs do?**

Anthropic's "The Claude Code guide for startups" (August 20, 2026) reports that some of its featured companies built custom agents for code review, testing and CI. Translucent founder and CEO Jack O'Hara named the "Translucent code reviewer" as his favorite agent. He said it fans out across a change, reviews it from multiple angles, and synthesizes the results the way one of the company's senior engineers would, but faster than any one person could. Clay aimed at bugs: co-founder and CEO Kareem Amin said Clay built an agent that handles bug triage "from first pass to suggesting code changes for fixes."